A training rollout covering 30,000 people was underway across the professional services firm PwC when Anthropic published its customer Q&A about the firm's use of Claude Code. The rollout was described as in progress, not finished. The 30,000-person figure appears as a headline number in that Q&A, which features PwC partner Ussama Baggili, whose systemized Claude Code workflows spread to a firm-wide training initiative.